# Five mistaken beliefs about refused attestation saves

Each belief below concerns the Security posture page in claude.ai, where members save attestations (values on controls, which can have a comment and an end date). They apply to refusals over a comment that the organization cannot see or that could not be loaded.

**"The refusal is a bug."** It is intentional. Saving might delete a comment that is hidden from you, so the page declines.

**"Renewing with the same value gets around it."** The page refuses in the same way for a renewal with the current value as for a switch to a different one.

**"A refused save may have partly gone through."** The attestation is left exactly as it was. The Activity Feed also has no activity for the attempt.

**"The end date waits while I sort this out, and once it passes I can save again."** Neither half is true. A refused renewal does not shift the date, so the attestation ends on schedule, including while you are waiting for an answer. Reaching the date does not lift the refusal. Anthropic does keep storing the ended attestation together with its comment.

**"Trying again is harmless."** For the message "This control's attestation has a comment that this page no longer shows for your organization," it is not. One outcome is another refusal: reloading does not end it, and it can apply to every member who can attest, including an Owner. The other outcome is worse, because in some cases the page lets the save through and the comment can be deleted without being shown. Contact your Anthropic account team rather than retrying or passing the save to a colleague.